Among the tools of the Xero plugin for Claude are four financial summary tools:

```
get_financial_position
get_cash_position
get_profit_and_loss
get_top_customers_by_revenue
```

These are the first four entries in the tool list on the plugin's Claude marketplace listing. That same listing says users can check their P&L (profit and loss), cash position and top customers directly from Claude.